**Q: Are the Analytics numbers in Claude for Government a separate estimate from whatever enforces spend limits? And what time zone am I looking at?**

They are not a separate count. Usage figures on the **Analytics** page of the Claude for Government organization admin portal are compiled from the same metering that enforces your users' spend limits.

For time zones, the **Overview** tab displays times in your browser's time zone, so two admins whose browsers are set to different zones will see different times for the same activity. That rule is specific to **Overview**. The beta **Breakdown** tab uses UTC days, and credit expiry dates in the credit panel are also given in UTC.